**How to answer a paused tool call in a Managed Agents session (TypeScript)**

Tool calls in a Claude Managed Agents session can stop and wait for your approval. These steps use the beta session APIs in `@anthropic-ai/sdk`.

1. **Detect the pause.** Watch the event stream for `agent.tool_use` and `agent.mcp_tool_use` events, and check `evaluated_permission`. The value `"ask"` marks a call that is held for your decision. You will see it with the `always_ask` permission policy, and also with the `auto` policy when it reached no determination for that call.

2. **Decide.** The `approve()` function below is one that you write. It can prompt a person or apply a rule of your own. If nobody is watching the run, have it refuse.

3. **Reply.** Send a `user.tool_confirmation` event whose `tool_use_id` is the paused event's `id` and whose `result` is `"allow"` or `"deny"`.

4. **Stay on the stream.** A `session.status_idle` event with the stop reason `requires_action` tells you that the session is waiting on you, so it is no reason to quit. Leave on any other idle stop reason, or on `session.status_terminated`.

```typescript
// stream: opened with client.beta.sessions.events.stream(session.id)
loop: for await (const event of stream) {
  switch (event.type) {
    case "agent.tool_use":
    case "agent.mcp_tool_use":
      if (event.evaluated_permission === "ask") {
        await client.beta.sessions.events.send(session.id, {
          events: [
            {
              type: "user.tool_confirmation",
              tool_use_id: event.id,
              result: (await approve(event)) ? "allow" : "deny",
            },
          ],
        });
      }
      break;
    case "session.status_idle":
      if (event.stop_reason.type !== "requires_action") break loop;
      break;
    case "session.status_terminated":
      break loop;
  }
}
```

The labeled `break loop` exits the whole iteration from within the `switch`.